The troubleshooting guide in the README of Anthropic's feature-dev plugin for Claude Code has an entry titled "Agents take too long," covering slow code exploration or architecture agents. It gives three answers: slowness is normal for large codebases, the agents run in parallel when possible, and the thoroughness pays off in better understanding. The plugin's agents for these jobs are `code-explorer` and `code-architect`.